**Getting a summary that starts with the summary itself**

Openers like "here is the summary" or "the summary is as follows" are unwanted when Claude's output is stored as a chunk summary for a search pipeline. To keep them out, a prompt can ban any preamble explicitly, quote such phrases as prohibited, and ask for a response that goes straight into concise content. Anthropic's Claude Cookbook guide to retrieval augmented generation (July 2, 2024) does this in the chunk-summarization prompt that its `generate_summaries` function sends to `claude-haiku-5-5`.